**Code review: a Python capability table for preserved thinking**

This plain Python table belongs to an application's router. It records where Claude models have preserved thinking, the feature that decides which thinking blocks from earlier turns a model can use. The dictionary keys are the application's own labels.

```python
FOUR = {"claude-fable-5-1", "claude-opus-5-5",
        "claude-sonnet-5-5", "claude-haiku-5-5"}

PRESERVED = {"bedrock": FOUR, "foundry_azure": FOUR}

def standing_rule_applies(platform, model):
    return model in PRESERVED[platform]
```

**Comment 1.** The `bedrock` entry is right. Through the Messages API on Amazon Bedrock, the feature covers just Claude Fable 5.1, Claude Opus 5.5, Claude Sonnet 5.5, and Claude Haiku 5.5. Keep the entry apart from Amazon Bedrock (bedrock-runtime), whose list is longer.

**Comment 2.** The `foundry_azure` entry is wrong. Microsoft Foundry (hosted on Azure) also has four Messages API models, but one differs: it has Claude Sonnet 5.6 where Bedrock has Claude Fable 5.1. Foundry hosted on Anthropic lists nine models and needs its own entry. The corrected Azure set is:

```python
{"claude-opus-5-5", "claude-sonnet-5-6",
 "claude-sonnet-5-5", "claude-haiku-5-5"}
```

**Comment 3.** `standing_rule_applies` shouldn't read from this table. It is meant to say whether the API can drop a thinking block produced by another account that is no longer in good standing. That rule has its own model list: Claude Fable and Claude Mythos models, Claude Opus 5.6, Opus 5.5, Opus 5, Sonnet 5.6, Sonnet 5.5, and Haiku 5.5. Claude Opus 5 is on it despite not being a preserved thinking model, so a check derived from feature support would miss it. Give the function a separate set.